The platform team where Aisha works has a server that exposes tools over MCP, and engineers keep asking whether @Claude can use those tools when they tag it in Slack. Aisha also needs to know which sessions would get them.

An MCP connection is the answer given by the `config-guide` skill of the claude-tag-troubleshoot plugin. A connection is an authenticated link to an external service, and the MCP kind attaches an MCP server to sessions. Once the server is attached, its tools become available in any session where the identity profile carrying the connection applies. The reach of the tools therefore follows the profile Aisha selects.

To set it up, she goes to claude.ai → admin settings → Claude in Slack, selects that identity profile, opens Connections and adds the one she needs. The tools show up starting with the next new session.